**Checking a stored key against something outside the API**

A payroll software team saved a public key months ago from `GET /v1/compliance/transparency_log/keys` and uses it to check signatures on its record of Access Transparency events. A reviewer asks how they know the key is real, since it arrived from the same service that sends the signed data.

The record is the Access Transparency transparency log (beta), an append-only log read through the Compliance API. Its checkpoints are signed statements committing to every entry so far. For every key that signs them, Anthropic posts a fingerprint in the "Published key fingerprints" table of its documentation. That table sits outside the API, so the serving path cannot change it.

The team computes SHA-256 over the key's DER `SubjectPublicKeyInfo` and compares the 64 hex digits with the table. A key pinned by tooling can be checked the same way.